# A Walk from First Exposure to Revenue

The metrics in the performance-report skill, found in the marketing plugin of Anthropic's knowledge-work-plugins repository, can be followed in sequence from an audience's first contact to closed revenue.

**Being seen.** Social share of voice divides your mentions by total category mentions to show brand visibility versus competitors. Follower growth rate compares net new followers with total followers per period. For ads, frequency is the average times a user sees an ad and warns of fatigue, while Quality Score in search is Google's 1-10 relevance rating for how well ad, keyword and landing page align.

**Holding attention.** A video's hook is judged by view rate, views / impressions, and its quality and length fit by completion rate, completed views / total views. On content pages the skill follows pageviews, unique visitors, average time on page, scroll depth, social shares and backlinks earned. Content bounce rate, single-page sessions / total sessions, reflects content-audience fit and user experience.

**Converting.** Some users convert after seeing an ad they never clicked. These view-through conversions show what display or awareness campaigns contribute. Leads attributed to content are counted too.

**Qualifying.** Leads that satisfy marketing's qualification criteria are marketing qualified leads (MQLs), and MQLs accepted by sales are sales qualified leads (SQLs). The ratio SQLs / MQLs indicates lead quality and marketing-sales alignment.

**Earning.** Content ROI sets attributed revenue over content production cost. Revenue from marketing-originated deals is marketing-sourced and shows direct contribution, whereas revenue from deals marketing touched is marketing-influenced and shows broader impact.